**Q: New to this. What fields should I expect in the JSON that an MCP Inspector load test produces?**

The summary names the `tool` and the run's settings, such as `concurrency` and `durationMs`. Counts follow: `requests`, `ok`, `toolErrors`, `errors` and `errorRate`. Timing and rates are in `elapsedMs`, `throughput` and `okThroughput`, and failure texts are tallied in `errorMessages` and `toolErrorMessages`.

Two latency objects, `latencyMs` for successful calls and `errorLatencyMs` for failed ones, hold the same eight keys:

```json
"latencyMs": {
  "min": 2.1,
  "mean": 14.5,
  "p50": 12.9,
  "p90": 22.4,
  "p95": 30.7,
  "p99": 61.3,
  "p999": 140.2,
  "max": 212.8
}
```

Either object is `null` when it has no calls. Some options, such as `--load-rate`, add further fields.